**Are my worst-scoring cases really the app's fault?**

*Hi! I sorted the baseline for my Claude-powered summarizer by score and I'm itching to fix the bottom ones. Can I assume those are true failures?*

Verify a handful of them first. For several of the lowest-scoring baseline cases, read three things: the model's actual output, the judge's reasoning, and the expected value (the ground truth). Ask whether the judge graded fairly and whether the ground truth is correct. If the rubric or an expected value is wrong, every round will chase a fix for what is really a measurement error. In the `/claude-api hillclimb` workflow for improving an app against a fixed eval, this spot-check must happen before round 1.